**I'm new to memory stores on Amazon Bedrock. I have a memory's ID, so is that enough to delete it with the Claude API, or do I need something else as well?**

You need two IDs. The beta Delete a Memory endpoint on Amazon Bedrock has two path parameters, both strings:

- `memory_store_id` identifies the memory store that holds the memory. It looks like `memstore_...`.
- `memory_id` identifies the memory that you want to delete. It looks like `mem_...`.

They go into the path in that order:

```
DELETE /anthropic/v1/memory_stores/{memory_store_id}/memories/{memory_id}
```

The prefixes give you a quick check against swapping them: the `memstore_` value follows `/memory_stores/`, and the `mem_` value follows `/memories/`.